**Q: Who is Capitec, and how big is it? I saw it listed as a Claude customer.**

Capitec is one of South Africa's largest banks by client volume, and it is the subject of a Claude customer case study published by Anthropic. According to that case study, the bank serves over 26 million clients. Just over half of them do nearly all of their banking through the Capitec app rather than in a branch. Keeping the app running falls to around 150 engineers, who belong to a technology team of about 1,000 people. Those engineers rebuilt the app on Amazon Web Services (AWS) after years of strain.